**`reply_mode` in the Claude Tag API**

`reply_mode` controls when Claude replies in a Slack channel. The Claude Tag API, in beta for Claude Enterprise organizations, accepts four values for it: `{"type": "automatic"}`, `{"type": "mention_only"}`, `{"type": "always_awake"}`, and `{"type": "thread"}`. Unlike the other channel settings, it can't be cleared by sending `null`, so send `{"type": "automatic"}` instead. Some values aren't available in every channel or organization.

```json
{"settings": {"reply_mode": {"type": "mention_only"}}}
```